# Worked example: approving and checking a teammate's credential in Claude Tag

Priya holds the **Claude Tag Admin** permission in her company's Claude organization. That permission, or the **Owner** role, is what adding connectors requires. Her on-call team wants Claude to read metrics from Datadog while debugging in Slack, which calls for a connector: Claude's own credential for the tool, in this case a Datadog API key.

Her teammate Marco has the key and submits it through a setup link. He then tells Priya that it's done.

**The pending request.** A credential submitted this way doesn't take effect on submission. Priya opens admin settings and goes to the **Requests** tab, which belongs to **Notifications** or **Home**. Marco's submission is waiting there, labeled **Approval needed**, and it would keep that label until an admin reviewed and approved it. She reviews it and approves.

**The connector list.** Next she wants evidence that the connector saved. The place to look is the **Claude's connectors** tab, where saved connectors are grouped under **Services** or **Custom hosts**. She finds the Datadog connector there.

**The credential details.** Priya opens the connector's page and reads the **Access from** table, which answers two questions:

- *Which hosts receive this key?* The table lists every credential together with the hosts it's sent to.
- *Where does the key apply?* The **Used at** column shows that.

She reads the second answer closely, because the credential is Claude's account in Datadog and anyone in a channel where the connector applies can use it. Seeing the places she intended, she tells the on-call team that Claude has Datadog access.